An attestation comment can be visible on the Security posture page and still be absent from the Compliance API output. The Security posture results endpoint does not return comment text, so a client should not conclude from an empty value that nobody wrote one. In the response, this appears as `null` in every `comment` field, with `comments_status` set to `not_permitted` or `not_enabled`. The `not_enabled` value describes the endpoint's behavior and says nothing about whether a comment was saved.